An incident-response agent on the Claude API condenses its old history and keeps the newest turns verbatim. In Python, it combines `summarize(messages[:-k])` with `messages[-k:]`. After each condensation, the recent turns' reasoning fails to verify.

Preserved thinking checks that the conversation before a replayed `thinking` block is unchanged. Keep-tail compaction and keep-first truncation remove older turns while the first message and newest turns remain. The break is `tail_kept`, kind `blocks_removed`, and the `prefix_diff.py` diff script shows `messages[i..j] removed` with `messages[0]` intact.

The retained thinking verifies only behind an on-demand compaction block, under the `compact-2026-09-04` beta. Without that beta, send `drop_block` (the `prefix_mismatch_behavior` mode that drops failing blocks) from the compaction onward, or strip that thinking as a recorded decision. Never do this in the middle of a tool round, such as while a log-search call awaits its result. Measure, decide, and record the decision.